**Troubleshooting notes: surprises after Claude Code 2.1.326**

Each entry pairs something a Claude Code user may notice with the change in version 2.1.326 that explains it.

**A wildcard allow rule no longer clears a command in auto mode.** Auto mode disregards some wildcard shell allow rules, for instance those naming no program or starting with `$HOME`, and leaves those commands to the safety check. Wildcard rules whose program is a Windows backslash path are judged as well, so matching calls can be blocked. Exact rules still allow their commands, and Anthropic wrote that it planned to restore rules starting with `.\`.

**A subagent's git command is refused.** Subagents isolated in a worktree refuse some Bash git commands that can rewrite branches shared with the user's checkout. This holds in any repository, and sessions are not affected.

**A worktree will not go away.** `ExitWorktree` declines removal while a background subagent or shell command may still be running inside, unless Claude passes `discard_changes`.

**Pressing `y` in `/plugin` does nothing.** Uninstall, remove and switch questions became lists driven by the arrow keys and Enter, with Esc to cancel, and `y`, `n` and `u` stopped answering them. Uninstalling also deletes files extracted from `.mcpb` and `.dxt` bundles unless another plugin uses the same bundle.

**An agent was built on Managed Agents.** That is the `/claude-api` skill's default, unless the user wants to host the agent loop.

**Setup no longer preselects Dark mode.** First-run setup now starts on "Auto (match terminal)".

**Prompt suggestions are unwanted in VS Code.** The new `claudeCode.promptSuggestions` setting turns them off.